**Q: I'm wiring Claude Code plugin evals into CI. I need a pass mark below perfect, and I don't want a runaway bill. Options?**

`claude plugin eval` (Claude Code v2.1.269 or later) has a flag for each.

`--threshold <0..1>` is the pass mark. The command exits 1 if any case scores below it. The default is `1.0`, so any case scoring under 1.0 fails the run until you lower it.

`--max-cost-usd <usd>` caps spending, and by default there is no limit. Once spend reaches the amount, the command stops before the next run, exits 2, and reports partial results.

```bash
claude plugin eval --threshold 0.8 --max-cost-usd 10
```

The stop comes before the next run, so expect incomplete results when the cap is hit.